# Design note: one log line per tool call in Claude Code

**Goal.** A developer wants a readable log of the tool calls in a Claude Code session. A `PreToolUse` command hook fits, as it runs before each matching tool call is processed and receives JSON on stdin.

**Base columns.** Three fields come with every `PreToolUse` event on top of the common hook input: `tool_name`, `tool_input` and `tool_use_id`. The log records the name and the ID directly. Since the fields of `tool_input` depend on the tool, the design pulls out only what it understands.

**Shell calls.** The PowerShell tool mirrors the Bash tool. Its input has `command` (such as `"Get-ChildItem -Recurse"`), an optional `description`, an optional `timeout` in milliseconds and `run_in_background`. One lookup of `command` therefore serves both tools.

**MCP calls.** For a tool from an MCP server, Claude Code v2.1.274 or later adds `mcp_server`:

```json
"mcp_server": { "name": "tracker", "source": "project" }
```

Here `source` reports the origin of the server's definition. `plugin` and `sdk` are among its values, as are configuration scopes like `user` and `project`. The log keeps both properties.

```python
import json, sys

event = json.load(sys.stdin)
server = event.get("mcp_server", {})
with open("tool-calls.log", "a") as log:
    print(event["tool_use_id"], event["tool_name"],
          event["tool_input"].get("command"),
          server.get("name"), server.get("source"), file=log)
```

**Constraint for later versions.** If the hook starts deciding which servers to trust, that decision rests on `source`. Neither `name` nor the `mcp__<server>__` prefix of the tool name should be used for it. The full value list, and the handling of a value that the hook does not recognize, are given under `McpServerProvenance` in the Agent SDK reference.